**Rename Session Tab, Add Session Tab to Group, Mark Session as Unread**

These three commands in the Claude Code VS Code extension act on the session in the active Claude tab:

- **Rename Session Tab** renames that session.
- **Add Session Tab to Group** adds it to a session group you pick or create.
- **Mark Session as Unread** marks it as unread in the sessions list.

All three require extension version 2.1.257 or later, and none has a keyboard shortcut.